**Tool use with Claude**

Tool use is the Claude Platform feature through which developers give Claude tools for calling external services and APIs. It works from within the Messages API, the interface that offers direct model prompting access and suits custom agent loops. A developer already sending Messages API requests adds tools there when Claude needs to reach a service outside the conversation.